**My understanding is that Bulk Photo & Video Upload for Etsy bundles five skills, not only an uploader. Is that correct?**

That is correct. The Claude marketplace listing for Bulk Photo & Video Upload for Etsy shows five skills, each a named capability for one kind of seller request:

- `add-listing-videos` adds or swaps the video on a listing.
- `bulk-upload-photos` uploads product photos to one or many listings.
- `find-photo-gaps` finds listings with few photos, no video, no alt text or a weak main photo.
- `main-photo-and-alt-text` chooses the main photo and writes alt text.
- `photos-for-options` links photos to options such as colours or styles.